**One of our Claude organizations is HIPAA-ready. I assumed it can join centralized management, but only if someone specific signs off. Do I have that right?**

You do. Anthropic's Claude changelog, in announcing that centralized management is generally available, says HIPAA-ready organizations can now enroll, with approval from their Primary Owner. That approval is the condition attached to these organizations. Centralized management puts a parent organization above a company's Claude Enterprise and eligible Claude Platform organizations to manage domains, single sign-on, directory sync (SCIM) and related security settings. Since enrollment can't be undone, the Primary Owner of a HIPAA-ready organization is approving a permanent step.